**Since `anthropic_federation_rule_workspace` links a rule to a workspace, I assumed its `id` would be some combination of the two. Correct?**

That assumption is mistaken. In the Anthropic Terraform provider, the read-only `id` attribute of `anthropic_federation_rule_workspace` is the tagged ID of the workspace the rule is enabled for. Its description, "Tagged ID of the workspace to enable this rule for.", is the same one given for the required `workspace_id` argument. A combined form does exist, but for a different purpose: `terraform import` takes `<federation_rule_id>/<workspace_id>`. When you need the rule's ID from this resource, use `federation_rule_id` rather than `id`.